Version 2.1.76 is the minimum Claude Code release that Anthropic's mcp-server-dev plugin gives for one MCP feature, with later releases also qualifying. The plugin treats the number as version-sensitive, so it lists it in `versions.md`, the `build-mcp-server` skill's table of claims to check first on an update, where it is marked as last verified in 2026-03. The feature that this minimum applies to is elicitation.